**Is fallback credit generally available, and can I use it outside the Claude API?**

*We deploy on several clouds. I assumed fallback credit was a Claude API exclusive that needs no header.*

Neither assumption holds. Fallback credit, the feature that lets a retry after a refusal redeem a credit token, is in beta, and its beta header is `fallback-credit-2026-07-01`. The beta runs on the Claude API, Amazon Bedrock, Amazon Bedrock (bedrock-runtime), Claude Platform on AWS, both the Anthropic managed and Google managed versions of Claude Models on Google Cloud, and Microsoft Foundry. Every one of those platforms carries beta status, so none of them offers the feature as generally available.